Three teaching assistants share one Python notebook that calls Claude, and each of them keeps overwriting the same line with a personal Claude API key before running it. The Anthropic Python SDK lets them stop editing that line. The client, the object that sends requests to Claude, is created with `anthropic.Anthropic(...)`, and its `api_key` argument has a default: when no key is passed, it falls back to `os.environ.get("ANTHROPIC_API_KEY")`.

```python
import anthropic

# Key passed explicitly
client = anthropic.Anthropic(api_key="your API key")

# Key read from the ANTHROPIC_API_KEY environment variable
client = anthropic.Anthropic()
```

Each assistant sets the `ANTHROPIC_API_KEY` environment variable on their own machine and runs the second form unchanged. The Claude Cookbook Deepgram notebook, published April 10, 2024, uses the first form with a placeholder key and notes the default in a comment.